A team lead at an e-commerce firm sees token counts climbing and wants to know what kind of tokens they are and who is consuming them. Her Claude Code telemetry is already in Prometheus.

Kashyap Coimbatore Murali's Claude Code ROI guide gives a query for each question, both built on `claude_code_token_usage_tokens_total`. Grouping by `type` splits usage into input, output, cacheCreation and cacheRead. Grouping by `user_email` gives a total per person. With the guide's sample results:

```promql
# Token usage by type (input/output)
sum(claude_code_token_usage_tokens_total) by (type)
{type="input"} 751
{type="output"} 1863
{type="cacheCreation"} 2136
{type="cacheRead"} 78465

# Token usage by user email
sum(claude_code_token_usage_tokens_total) by (user_email)  
{user_email="user@company.com"} 83215
```

In that sample, cacheRead is by far the largest type, and the four types add up to the single user's 83215 tokens.